**Q: Once I've built a presentation with Brightdeck in Claude, I'd like to pass it to a couple of colleagues, and maybe pull their access later. Does the plugin have anything for that?**

It does. Brightdeck's listing in the Claude marketplace includes four tools for sharing and permissions:

- `deck_share_presentation`
- `deck_get_share_link`
- `deck_list_permissions`
- `deck_revoke_permission`

The first two concern sharing a deck, and the last two concern its permissions, with `deck_revoke_permission` being the tool whose name matches taking access away. They sit in the same tool list as Brightdeck's tools for creating, updating and exporting presentations.